`$client->beta->sessions->events` is the part of the Claude PHP SDK that handles the events of a Claude Managed Agents session, under the SDK's `beta` namespace. Three of its methods do the work, and each takes the session ID first. `streamStream()` tails live events as they happen, and it needs a streaming HTTP transporter. `list()` returns the events that already occurred. `send()` posts new events into the session, such as a user message or the result of a custom tool.

```php
$streamingClient = new GuzzleHttp\Client(['stream' => true]);
$stream = $client->beta->sessions->events->streamStream(
    $session->id,
    requestOptions: ['transporter' => $streamingClient],
);
$past = $client->beta->sessions->events->list($session->id);
```